Tomasz maintains the company-wide configuration for Claude Code. After his last rollout he spotted two typos: one credential entry says `"mode": "hide"`, and another has a malformed variable name. He wants to know whether the mistakes switched off the whole list of protected secrets.

They did not. In managed settings, which an organization deploys to its machines, Claude Code validates each `sandbox.credentials` entry separately. An entry whose `mode` is unknown, or whose `path` or `name` is invalid, is stripped, so his two faulty entries no longer apply. Other invalid entries, those that retain a valid `path` or `name` and a `mode` of `mask` or `deny`, are degraded to `deny` instead.

In both cases Claude Code issues a warning and goes on enforcing the valid entries that remain. Tomasz should correct the mode to `"deny"` or `"mask"` and repair the name.